**Agent integration in the Zoom Cobrowse SDK**

Agent integration is the step in a Zoom Cobrowse SDK build where an agent joins a customer session that is already active. According to the `cobrowse-sdk` skill of the partner-built Zoom plugin, kept in Anthropic's `knowledge-work-plugins` repository on GitHub, the join works by PIN and uses an agent-role token. The PIN is how the agent reaches the customer's session, and the token is the kind issued for the agent role. The skill's page on the topic, `examples/agent-integration.md`, directs readers to two further references, Get Started and Authorization (official).